**Q: We've been running on Claude Fable 5 and I'm eyeing Fable 5.1. A teammate says the Claude API prices are exactly the same. True?**

Four of the five rates match. Claude Fable 5.1, Claude Mythos 5.1, Claude Fable 5 and Claude Mythos 5 all charge, per million tokens (MTok), $10 for base input, $12.50 for 5-minute prompt cache writes, $20 for 1-hour prompt cache writes and $50 for output.

Cache hits, meaning reads of a prompt prefix from the cache, are where your teammate is wrong. They cost $0.25 / MTok on Fable 5.1 and Mythos 5.1, and $1 / MTok on Fable 5 and Mythos 5. Ten million cached tokens read would cost $2.50 on Fable 5.1 and $10 on Fable 5. The Mythos models have limited availability.